Before a university IT team ships its archive of staff conversations with Claude, a manager asks which products it can call settled and which deserve a caveat in the release notes. The developer had treated every product alike.

Coverage in the Compliance API session endpoints, which return transcripts for Claude Enterprise organizations, has two levels. Three products are stable: Cowork (both local sessions on users' machines and remote sessions in the cloud), Claude Code, and Claude for Microsoft 365.

Coverage is in beta for Claude Science, the Claude add-ins for Google Docs, Google Sheets and Google Slides, Claude in Chrome, Claude Tag, and the new projects experience.

Since the `product_surface` value identifies the product in responses, the archive can show a beta badge from it. For example, `claude_code` and `cowork_remote` records need none, while `claude_science` and `claude_tag` records get one.